**Countersignatory: buying a human judgment from inside an agent**

Countersignatory is a plugin listed in the Claude marketplace. Its listing describes it as an exchange on which software purchases a bounded human judgment at a published spot price, meaning the going rate for that kind of task. The situation it addresses is an agent arriving at a step that it should not take alone. Sending a refund, publishing a page and accepting a label are the examples given. At such a step the agent can price the task, buy it, and receive an answer from a named human.

One product can be bought at present. It is called Check, its identifier is `check.general`, and it consists of an answer from one screened human. With a 24-hour deadline, Check costs $1.25.

The judgment is shaped by three task templates. An approval task is answered with approve or reject. A verification task is answered with true, false or `cannot_tell`. A judgment task is answered with a single label chosen from a set of up to 10. All three templates include a reason with the answer, and every answer states who gave it and how that person is disclosed.

The people answering are few for now. While order volume is low, a named group answers by hand, and that group is currently the founder, who is disclosed as such. Because of this manual handling, deadlines are at least one hour.